**Restarting, pinning and configuring an nf-core run**

A failed nf-core run can continue from its checkpoint with this command:

```bash
nextflow run nf-core/<pipeline> -resume
```

Other needs have their own flags. Fixing the pipeline version is the job of `-r`, choosing the reference is done by passing an iGenomes key to `--genome`, and running under Docker takes `-profile docker`, with `singularity` used instead on HPC. The nextflow-development skill in Anthropic's knowledge-work-plugins repository (bio-research plugin) lists these four as its key flags.